Someone adding an API trigger to a Claude Code routine will see, in the URL that the modal window displays, an identifier beginning with `trig_`. That prefix is correct even though `routine_` might seem the natural choice. The string is the routine's identifier, and it fills the `routine_id` path parameter in `/v1/claude_code/routines/{routine_id}/fire`, the experimental endpoint that starts a run of the routine over HTTP.